# Decision guide: interview or blank template with `claude plugin eval init`

`claude plugin eval init [name] [options]` creates an eval suite for the Claude Code plugin in your current directory. It requires Claude Code v2.1.269 or later. Run it from the plugin's root, the folder containing `.claude-plugin/plugin.json` or the skill's `SKILL.md`. Cases go into the manifest's `experimental.evals` directory, or `evals` if that isn't set, and `--eval-dir <dir>` picks another directory below the current one.

What the command does depends on where and how it is run.

| Your situation | What to run | Result |
| :- | :- | :- |
| You want help designing cases and have a terminal | `claude plugin eval init` | An interactive session opens for an authoring interview |
| You will write the case by hand | `claude plugin eval init <name> --bare` | A blank `prompt.md` and `graders/criteria.md` |
| There is no terminal | `claude plugin eval init <name>` | A blank single-case template |
| Only the interview is acceptable | `claude plugin eval init -i` | The interview, or a failure if no terminal is attached |
| Claude runs the command inside a Claude Code session | `claude plugin eval init` | Interview instructions printed for that session to follow, with no template |

Choose the interview when you want the graders, which score each run, checked against your judgment. Claude reads the plugin, asks what it should do well, proposes cases and graders, writes the files, then runs the cases and goes through the grades with you.

Both template routes require the case `name`. It must begin with a letter or digit and use only letters, digits, `.`, `_`, and `-`. Names Windows can't store, such as `con` or one ending in `.`, are refused on every platform.